Sandboxing in Claude Code provides isolation at the level of the operating system (OS). It covers two areas, the filesystem and the network. Sandboxing is among the controls that a platform team sets up for an organization, and the Claude Academy AI-native SDLC playbook places it after permissions and before hooks in its approximate rollout order.